The `init_skill.py` script described in the skill-creator guide of Anthropic's plugin-dev plugin does four things when it sets up a new Claude skill. It creates the skill directory at the specified path. It generates a SKILL.md template with proper frontmatter and TODO placeholders. It creates the example resource directories `scripts/`, `references/` and `assets/`. Finally, it adds example files to each of those directories, and these can be customized or deleted.

```bash
scripts/init_skill.py <skill-name> --path <output-directory>
```